**Worked example: from one March deck to a recurring Claude Cowork task**

An analyst has `variance-mar-2026.xlsx` and needs board slides. She follows the Claude Academy use case "Variance to exec slides," listed under Finance at 10 minutes, in which Claude Cowork produces headline, drivers and outlook pages as a .pptx.

**First run.** Her folder also contains last quarter's deck, `Q4-board-finance.pptx`. She does not describe its layout in words. After listing the three pages, her prompt ends this way, so the real deck serves as the example:

```
Match last quarter's deck layout and write the .pptx to the close folder.
```

**Saving the method.** Once the slides meet her standards, she captures them in a skill. Cowork allows either saving the task as a new skill or customizing a plugin skill such as the Finance plugin's `/financial-statements`:

```
Make what we've done in this task so far into a skill, or edit the /financial-statements skill with my feedback.
```

She shares the customized skill with teammates, so each business unit uses the same structure, the same materiality line for reportable variances and the same framing.

**Scheduling.** She types `/schedule` in the prompt, although opening Scheduled in the Cowork sidebar would also work:

```
/schedule Every Monday at 9am, if a new variance workbook is in FY26-Close/Board-prep, build the three exec slides from it and write the .pptx to that folder.
```

The customized skill then builds the three pages from the newest variance workbook.